Anthropic's C# SDK for the Claude API takes backward compatibility seriously so that developers can rely on a smooth upgrade experience. The commitment has limits. The `Anthropic` package generally follows SemVer (Semantic Versioning), but two kinds of backward-incompatible change may still appear in minor versions: changes to technically public internals that are not intended or documented for external use, and changes not expected to impact the vast majority of users in practice.